**Adding a tool's output to the conversation in Python**

After running a function that Claude requested through the Claude API, the developer adds the output to the message history so that it can go out in the follow-up request. The output is wrapped in a block of type `"tool_result"` with the ID of Claude's tool use block, and that block is placed in a new message. The role given to that message is `"user"`.

```python
messages.append({"role": "user", "content": [{"type": "tool_result", "tool_use_id": response.content[1].id, "content": result, "is_error": False}]})
```